An adoption lead at a design agency built a live counter of how many colleagues have answered a questionnaire in Claude. The counter shows more answers than there are people on the invited team.

The counter tallies `claude_survey_response_submitted` activities from the Claude API's compliance activity feed. Each one records that a member submitted a response to an in-app survey run by their organization, identified by `survey_id`. A retried submission can produce more than one record for the same response, so a raw count can overstate participation.

```
GET /v1/compliance/activities?activity_types[]=claude_survey_response_submitted
```

These records also omit the response content, so the feed cannot show what anyone wrote. An organization admin can download a survey's responses as a CSV file with one row per response, including the answers. That download is logged as `claude_survey_responses_exported`, whose `response_count` gives the number of submitted responses in the export.